**End-to-end verification in multi-session computer use agents**

End-to-end verification should run at the start of each session for agents that use Claude's computer use tool across multiple sessions. Running it only after implementation is not enough. The computer use tool is the Claude API feature that gives Claude screenshot, mouse and keyboard control of a desktop. The reason for checking at session start is that browser-based checks catch regressions left by prior sessions, which code-level review alone misses.